**Q: I'm new to administering the Claude Office add-in and have been told to write an `access_policies` value. What does one rule look like?**

Each rule is called a statement and has the form `{ effect, action, resource? }`, as documented in the claude-for-msft-365-install plugin in the anthropics/financial-services repository. `effect` is either "allow" or "deny". `action` is a feature slug, meaning a feature's identifier, or an array of slugs. The optional `resource` is `{ type, identifiers, description? }`, where `type` is "open_file" or "uploaded_file". The `access_policies` value is one JSON array of these statements:

```json
[
  { "effect": "deny", "action": ["file.upload", "skills.authoring"] }
]
```

If the add-in meets an action slug it doesn't recognize, it skips the slug and reports it, which keeps the setting forward-compatible.